The workshop schedule for Code with Claude: Extended Tokyo on 11 June 2026 listed 45-minute sessions led by Anthropic staff. "How we Claude Code" with Jason Schwartz was set for 10:00 – 10:45, and "Ship your first Managed Agent" with Koki Yoshida for 11:00 – 11:45. Sam Jiang's "Agents that remember" was listed for 12:00 – 12:45, and Liam Plambeck's "Agent Battle: Mine the most diamonds in 45 minutes" for 15:00 – 15:45.